Contributors to an open-source astronomy-club assistant send patches weekly, and any of them could innocently add tonight's date to the system prompt on every request. The maintainer wants the pipeline to catch that before release.

A re-rendered `system` prompt is a prefix edit under preserved thinking on the Claude API. On models such as Claude Fable 5.2, each `thinking` block is signed against the system prompt, `tools` and earlier messages, and any change breaks the match.

CI can enforce this. The maintainer stores one multi-turn capture for each traffic class, for example observing-plan chats and telescope-setup chats, and replays each with `prefix_mismatch_behavior` set to `"error"` under the header that enables it. A new prefix edit then fails the request, and with it the build. CI is the right home for `"error"` even while production cannot use it because a measured cause remains unfixed.